Election night sends a burst of fact-checking jobs to a newsroom's agent, and an editor adds servers by hand whenever reporters start complaining. The C# developer behind the tool wants one number that tells the autoscaler when to do it.

That number is `depth` in the work queue statistics of a self-hosted Claude Managed Agents environment (beta, header `managed-agents-2026-04-01`). It counts items waiting to be claimed, meaning jobs that no worker has picked up yet, and it is the field to use for scaling the worker fleet or alerting on backlog.

The statistics come from `GET /v1/environments/{environment_id}/work/stats`, which is `client.Beta.Environments.Work.Stats()` in C#. In C# and Go the field is spelled `Depth`. The autoscaler should read it from outside the worker host, authenticated with the organization API key. Items that a worker has claimed but not yet acknowledged are counted separately, in `pending`.